Dispatchers at a taxi cooperative ask their assistant how many cars are free in a district. The answer lives in a plain Go function, `countFreeCars`, and the developer wants Claude to be able to call it.

In the Anthropic Go SDK, `toolrunner.NewBetaToolFromJSONSchema` turns a handler into a tool for the beta tool runner, which runs the tool use loop automatically. It takes a name, a description and a handler, in that order:

```go
type FreeCarsInput struct {
    District string `json:"district" jsonschema:"required,description=The district name"`
}

carsTool, err := toolrunner.NewBetaToolFromJSONSchema(
    "get_free_cars",
    "Count the free cars in a district",
    func(ctx context.Context, input FreeCarsInput) (anthropic.BetaToolResultBlockParamContentUnion, error) {
        return anthropic.BetaToolResultBlockParamContentUnion{
            OfText: &anthropic.BetaTextBlockParam{
                Text: fmt.Sprintf("%d cars free", countFreeCars(input.District)),
            },
        }, nil
    },
)
if err != nil {
    log.Fatal(err)
}
```

The call returns both the tool and an error, so the error is checked before `carsTool` goes into a `[]anthropic.BetaTool` for the runner. The input schema is generated from the struct's tags.